An organization may want each pull request in a GitHub repository reviewed automatically, without a developer typing a command. Claude Code's `/code-review` command serves a different case, since it runs locally in the session where someone is working. Automatic review of every GitHub pull request comes from a managed service, enabled by an Owner or Claude Ship admin, named Code Review.